To get past an agency's gateway that reads `X-Api-Key`, the developer of a TypeScript sheet-music catalog added that header to the client defaults. The gateway accepts the calls, but its logs show the Claude key arriving twice, once in each of two headers.

The Anthropic TypeScript SDK v1 (API version `2026-10-21`) sends `apiKey` as `Authorization: Bearer <key>`, and adding another header doesn't remove that one. Setting `Authorization: null` beside the hand-set header does:

```typescript
const client = new Anthropic({
  apiKey,
  defaultHeaders: { "X-Api-Key": apiKey, Authorization: null }
});
```

Requests from this client now carry the key in `X-Api-Key` only. There is one exception: the environment work poller and worker are given their own key, so they leave the `X-Api-Key` and `Authorization` default headers out of their own requests. This setup doesn't change what those two send.